# Comparison: which saved theme a session gets in the Theme examples plugin

Theme examples, in Anthropic's `claude-plugins-official` repository, paints a chosen scene behind the Claude Code desktop window. The theme that a session receives depends on where it starts and on whether it made a choice of its own.

| Session | Theme it uses | Where the name is saved |
|---|---|---|
| In the project folder | The project's | Under the project folder's path |
| In a linked git worktree | The project's; applying or clearing there acts on the project | Under the path of the matching folder in the repository's main working tree |
| At the top of a worktree, when the project is a folder below the top of its repository | That of the repository's top folder | For that top folder |
| Started inside a submodule | A theme of its own folder | For that folder |
| With a choice of its own | Its own choice | Under the session's id, for the 200 sessions that chose last |

A session that runs elsewhere, such as over SSH or in WSL, stands apart from all of these: it shares no saved theme with the sessions on the local machine.

Having a saved theme does not mean that it is on screen at once. A new session, or one that has just run /clear, shows no theme until the user sends a message. In a reopened archived session, none appears at first.

Besides theme names, the plugin stores one more setting. It normally plays a fireworks show when Claude says "merged", and if the user turns that show off, the choice is saved too.